**Q: I see both "S&P Global MCP tools" and "Kensho LLM-ready API" mentioned for the tear-sheet skill. Same thing, I think?**

Yes, the tear-sheet skill in the S&P Global plugin (anthropics/financial-services) describes the S&P Global MCP tools as also known as the Kensho LLM-ready API. Step 3 of the skill's workflow pulls live S&P Capital IQ data through them.

Claude gets structured tools for seven kinds of information: financial data, company information, market data, consensus estimates, earnings transcripts, M&A transactions and business relationships. The query plan in each audience's reference file says what data each part of the document needs, and Claude maps those needs to whichever S&P Global tools are available in the conversation. According to the plugin's README, tear sheets require an S&P Global LLM-ready API subscription.